# Freezing the System Prompt Under Preserved Thinking

On the Claude API, models with preserved thinking (Claude Fable 5.2, Claude Mythos 5.2, Claude Fable 5.1, Claude Mythos 5.1, Opus 5.5+, Sonnet 5.5+ and Claude Haiku 5.5) attach a `signature` to each `thinking` block. The signature records the top-level `system` prompt, the `tools`, and every message that preceded the block. When the transcript is sent back, the API recomputes that record and requires a match, so a system prompt that renders differently on a later turn costs the conversation its reasoning or fails the request.

The remedy is to treat the rendered prompt as stored data. An application renders it once, when the conversation begins, and saves the resulting bytes with the conversation. Each later request sends those saved bytes instead of a fresh rendering, even after a restart, a deploy, a template update or a new client version.

Values that vary by session or request do not belong in `system` or in the opening message. These include the date and time, the user or account line, the working directory, the environment, instruction files only the developer controls, feature flags, and the model and client version. The application announces them once, in the first user turn or in a `role: "system"` message appended after it, and afterwards appends a new message describing only what changed.

Appending does not weaken an instruction. A mid-conversation `role: "system"` message has system-prompt authority and becomes part of the record that later thinking blocks are checked against. It is as strong as a re-rendered prompt, and no earlier thinking is invalidated.

Three boundaries justify a new rendering: a new conversation, a reset that the user invokes, and a request after compaction that sends no thinking blocks. Logging each one keeps a prompt difference at that point from being read as a bug.